In-house counsel at a craft brewery has a dozen beer names and wonders whether it matters which ones she lists when asked what she monitors. According to the cold-start-interview skill in Anthropic's ip-legal plugin, part of the claude-for-legal repository, it does. The brand protection answers feed two things: infringement triage and the portfolio renewal watcher.

The skill draws the line this way: "watched marks get active monitoring, unwatched marks wait for reactive review." A watched mark is one that she says she actively monitors for third-party use. If she lists her flagship lager and leaves out the seasonal labels, the lager falls in the first group and the seasonals in the second. She can also answer "none — reactive only." These questions come in Part 6 of the interview, which is optional and trademark-only.